**What a passing test proves**

Kenji, a release manager, keeps a launch checklist with the line "trace collector accepts data." A colleague pasted a JSON reply into the ticket, and Kenji wants to know whether it justifies ticking the box.

The reply came from the Claude API's Test a Telemetry Destination endpoint, a beta organization endpoint called with `POST /v1/organizations/telemetry_destinations/{destination_id}/test`. It sends one span named `anthropic.test` to the destination and reports the answer.

```json
{
  "result": {
    "type": "success"
  },
  "type": "telemetry_destination_test"
}
```

A `result` whose type is `success`, the object called `BetaTelemetryDestinationTestSuccess`, means that the destination answered the test span with a 2xx status. That is the field Kenji should look for. An HTTP 200 on the request alone would not be enough evidence, because the endpoint also returns 200 when the destination did not answer with a 2xx status.